After reading that Anthropic's testing infrastructure lost some results, a product owner asks whether unchecked code reached users. According to Sachin Malhotra's September 14, 2026 article, it did not. Anthropic's test selection service has a "listener" that records results from CI runs and a "selector" that uses them to choose tests for pull requests (PRs). Daily restarts made the service gradually fall further behind. When it lagged by more than an hour, which happened several times, many job results went unrecorded by the listener. Malhotra stressed that this did not mean CI never ran on those PRs or that untested code was pushed to production. The selector was deciding from stale data, which mostly meant running tests that were already very flaky or failing widely.